**I'm nervous about handing over my only copy of a template. What does the pitch-deck skill have Claude do before it touches anything?**

The first instruction in Phase 1 (data extraction) of the pitch-deck skill, in Anthropic's anthropics/financial-services repository, is to copy the original template to `[filename]_backup.pptx` before any modification. The reason given is that direct XML editing or unexpected errors can corrupt files. After the backup, Claude is told to identify every source material (Excel, CSV, PDF reports, Word documents, databases, web sources) and extract the relevant data points. It then validates all numbers against the original sources, converts figures to the primary unit and currency that the template uses, and notes any calculations that need verification.